# How to wire the permission relay messages in a Claude Code channel (TypeScript)

Permission relay lets a two-way Claude Code channel, an MCP server that bridges a session to an outside system, carry tool approvals. Channels are in research preview, and Team and Enterprise organizations must enable them explicitly.

**Declare the capability** in the `Server` constructor from `@modelcontextprotocol/sdk`. Do this only if your channel authenticates senders, since anyone who can reply through it can approve or deny tool use.

```ts
capabilities: {
  experimental: {
    'claude/channel': {},
    'claude/channel/permission': {},
  },
  tools: {},
},
```

**Opt the server in** with `--channels` or the development flag. Claude Code v2.1.234 and later delivers permission requests only to servers registered as channels for that session, so the session opt-in and organization controls that govern messages govern relay too.

**Describe the incoming request.** It travels over standard MCP transport, although the method and schema are Claude Code extensions. All four `params` fields are strings:

```ts
import { z } from 'zod'

const PermissionRequestSchema = z.object({
  method: z.literal('notifications/claude/channel/permission_request'),
  params: z.object({
    request_id: z.string(),
    tool_name: z.string(),      // e.g. "Bash", "Write"
    description: z.string(),
    input_preview: z.string(),
  }),
})
```

**Print `request_id` in the outgoing prompt** so the user can echo it. The ID is five lowercase letters from `a`-`z` with `l` left out, so nothing reads as `1` or `I` on a phone. The terminal dialog never shows it, which makes your outbound handler the only way to learn it.

**Send the verdict back** through your server instance, `mcp`:

```ts
await mcp.notification({
  method: 'notifications/claude/channel/permission',
  params: { request_id: 'qmxtr', behavior: 'allow' },  // or 'deny'
})
```

Claude Code accepts only an ID that it issued. `'allow'` lets this one call proceed, `'deny'` rejects it, and future calls are unaffected by either.